# Comparison: what a POST does to existing data in the Claude API's beta Organization endpoints

Several write routes in the Claude API's beta Organization endpoints use `POST`, but they treat stored data differently. The paths in the table follow the prefix `/v1/organizations`. RBAC stands for role-based access control.

| Resource | Path | Effect of `POST` |
|---|---|---|
| Webhook endpoint | `/webhooks/{webhook_endpoint_id}` | Changes only the fields sent |
| Project tags | `/apps/projects/{claude_project_id}/tags` | Sets or removes tags by merging |
| Claude Code managed settings configuration | `/claude_code/managed_settings/configuration` | Changes the mode, the RBAC Group order, or both in one atomic write |
| One RBAC Group's managed settings | `/claude_code/managed_settings/rbac_groups/{rbac_group_id}` | Creates or replaces |
| Default managed settings | `/claude_code/managed_settings/rbac_group_default` | Sets or replaces; `null` clears |
| Slack channel for Claude Tag | `/claude_tag/slack_channels` | Sets up the channel, then applies any `settings` |

**Partial writes.** Webhook updates and project tag updates leave unmentioned data alone. For tags, the values of keys that the request doesn't name are kept, and `GET` on the same path shows the project's tags.

**Replacing writes.** A group's settings and the default are replaced when posted. Both paths, like the configuration path, answer `GET`. The group path also takes `DELETE`, which deletes the settings and removes the group from `rbac_group_order`. The default is what members in no group of that order receive in `rbac_groups` mode.

**Atomic against two-step.** The configuration change is a single atomic write. Slack channel setup consists of two steps, with `settings` applied as an update applies them. When `settings` is refused, the caller receives the refusal, the channel remains set up with every setting unset, and `details.slack_channel_id` in the error gives its identifier.